**Recognizing a returning user**

Deciding whether someone has signed in before calls for an identifier that doesn't change between visits. With Sign in with Claude, a beta service, the email address isn't the lookup key. The identifier to use is scoped to a single OAuth app: repeat sign-ins there yield the same value, while any other app, even your own test or production twin, gets a different one for that person. It is the ID token's `sub` claim, and a match against a stored account is the cue to begin your own session.